Three needs point a developer toward one particular use case in the partner-built Zoom plugin for Claude: a common set of meeting features going out to several native clients, auth/signature and role policy that must stay consistent across platforms, and guardrails against version drift along with staged rollout checks on every platform. The use case written for these needs is called "Native Meeting SDK Multi-Platform Delivery."